Since everything is "technically a regulatory change", a watcher of regulatory feeds has to learn what actually matters to its user, and that materiality filtering is what the README of Anthropic's regulatory-legal plugin calls its value. For closer analysis, the same README points to `reg-gap-analysis` in the privacy-legal plugin, also part of claude-for-legal, and recommends using both together. In that pairing `reg-gap-analysis` does the deep dive, and regulatory-legal, presented as its automated version, does the watching.